A graduate student has every answer ready for a fillable conference registration PDF. She worries that a mistyped box name or an option the form does not offer might slip into the finished copy.

The last step for fillable forms in the pdf skill of Anthropic's anthropics/skills repository includes a validity check. FORMS.md tells Claude to run the following from that file's directory:

```
python scripts/fill_fillable_fields.py <input pdf> <field_values.json> <output pdf>
```

The three arguments are the original form, the JSON file listing a value for each field, and the filled-in PDF to create. Besides creating that PDF, `fill_fillable_fields.py` verifies that the supplied field IDs and values are valid. If it prints error messages, the skill's instruction to Claude is to correct the appropriate fields and try again, which means fixing those entries in `field_values.json` and rerunning the same command.